The removal of Claude Haiku 4.5 from the model selector had two dates. Anthropic announced it on October 15, 2026, and it took effect on October 29, 2026. The change applied to chat, Claude Cowork, and Claude Design on the Free, Pro, and Max plans, where the model selector is the menu used to pick a model.